**`"merge"` for Claude Code managed sources**

`"merge"` is the non-default value of Claude Code's `managedSourcesBehavior` key. With it, Claude Code applies every admin source that delivers a policy key and combines them by kind of key. Admin sources are remote settings, MDM or OS-level policy, and managed settings files; a policy key is any settings key other than `wslInheritsWindowsSettings` and `managedSourcesBehavior`. The user-writable HKCU registry stays out of the combination. The value requires Claude Code v2.1.242 or later.

```json
{ "managedSourcesBehavior": "merge" }
```